**Q: My admin swears my custom role has analytics access in Claude Enterprise, but I've clicked through all of organization settings and found nothing. Where is it hiding?**

Look in the user menu instead. The Analytics page is reached through Analytics in the user menu, not through organization settings.

On Claude Enterprise plans, the page requires the Analytics admin permission set to View on your custom role. Analytics has no Manage level, so View is the level to ask for. If you still can't reach it, confirm that your member role is set to "Custom" and that you're in a group assigned to the custom role, since admin permissions apply only to members whose role is "Custom."